**I've shipped tools and resources on my MCP server already. What kind of feature justifies adding prompts?**

Add prompts when you have workflows that users should be able to trigger on demand. A prompt in the Model Context Protocol (MCP) is a predefined workflow that the user launches, for instance with a button, a menu choice or a slash command. Three kinds of feature suit them especially well: predefined conversation starters, templates for common tasks, and specialized workflows optimized for a specific use case. Your existing tools serve Claude and your resources serve the app, so prompts cover the remaining party by giving the people using your app ready-made workflows to start when they want them.